Before sketching a wrapper library, Henrik, a software architect, wants to know how many hops the longest chain of lookups can take. In the Zoom Windows Meeting SDK, objects are reached by traversing a tree of singletons rather than by constructing them, and the Zoom plugin's singleton-hierarchy guide puts the maximum depth at 4. It lists two paths that go that far.

The first serves bulk breakout room creation: `IMeetingService` → `IMeetingBOController` → `IBOCreator` → `IBatchCreateBOHelper`.

The second serves bulk contact operations: `IAuthService` → `INotificationServiceHelper` → `IPresenceHelper` → `IBatchRequestContactHelper`.

Both end in a batch helper, which matches the purpose of Level 4: performance optimization through bulk operations instead of N individual calls. They start from different Level 1 services, one from the meeting service and one from the auth service.